Yuki connected BioRender in Claude this morning, signed in to Claude Code with the same Claude account and restarted it. She is writing a script for a microscopy pipeline and wants a figure template next, but she can't tell whether the terminal session knows about the link she made.

Claude Code has a command for checking. She runs:

```
/mcp
```

In the list that opens, she looks at the claude.ai section and checks that the BioRender connector is there. The connector is what lets Claude search BioRender's scientific templates and her files, and draft figures. If BioRender isn't shown, her next step is to select **Show unused connectors** at the end of that claude.ai section. Should she discover that she signed in under another Claude account, `/login` switches accounts, and she restarts Claude Code afterward.